The event type `"user.define_outcome"` sets an outcome on a Claude Managed Agents (beta) session. An outcome is a statement of finished work that a grader checks. Besides `type`, the event takes three fields. `description` is a string naming the task. `rubric` is required and holds the grading criteria. `max_iterations` is an optional integer that defaults to 3 and cannot exceed 20.

```python
{
    "type": "user.define_outcome",
    "description": "Build a DCF model for Costco in .xlsx",
    "rubric": {"type": "text", "content": RUBRIC_MD},
    "max_iterations": 5,
}
```

`RUBRIC_MD` in this Python example is a Markdown string of criteria.